Lena heads IT at a consultancy that uses Claude Platform on AWS. Finance wants the staff's Claude Desktop on 3P usage charged to one particular workspace, and she needs to tell the app which one and where it lives.

Two string keys in the managed configuration, both available since version 19.9903.0, cover this:

- `inferenceAnthropicAwsRegion` ("Workspace region") is the AWS region that the workspace belongs to.
- `inferenceAnthropicAwsWorkspaceId` ("Workspace ID") is the workspace that usage is billed to.

To get the ID, Lena opens the AWS Console and goes to Claude Platform on AWS > Workspaces. She enters it in the second key and the workspace's region in the first.

The workspace ID is consent-required: coming from a bootstrap server, it applies by default only after the user approves it, while an MDM profile value needs no approval.